Sofia runs the backend for an online language school and sees a rare error about once an hour. Her stored Zoom credential is still in the cache when a request picks it up, yet it has run out by the time it is used. She had set the cache entry to last exactly as long as the credential.

The oauth skill of the partner-built Zoom plugin in Anthropic's knowledge-work-plugins repository caches S2S (server-to-server) OAuth and Chatbot access tokens with a 10-second buffer before actual expiration, in order to prevent race conditions. Its Redis call is:

```javascript
await client.setex('zoom_access_token', expires_in - 10, access_token);
```

Here `access_token` and `expires_in` come from Zoom's token response, and `zoom_access_token` is the cache key. Subtracting 10 makes the entry disappear ahead of the token's actual expiration, so Sofia's code finds the cache empty and requests a new token.